**I've downloaded the Enterprise Frontier Safeguards (EFS) bucket file from the Claude Console. Exact commands, please?**

In bash or zsh:

```bash
terraform init
AWS_REGION=us-east-1 terraform apply -var "bucket_name=<bucket name>" \
  -var "organization_id=<organization id>" -var "region=us-east-1"
```

Once the apply finishes, press "Test setup" in the Claude Console.

Check the region before you run this. Anthropic recommends us-east-1, which is why it appears above, but if the command shown in the Console names a different region, use that one in both places. The S3 bucket and KMS key are created in the region that `AWS_REGION` sets, and a bucket in any region other than the one entered in the Console fails "Test setup".